`tool_use.input` is always an object in its final form, but a Claude Messages API stream delivers it as partial JSON strings to support maximum granularity. Each string comes in an `input_json_delta`, for example with `"partial_json": "{\"location\": \"San Fra"`. You can accumulate the strings and parse the JSON once `content_block_stop` is received. A `tool_use` block can also stay open without that event, so run tool calls only when the stop reason is `tool_use`.